Different APIs and different customization limitations set apart the Zoom Meeting SDK's two web views, Client View (CDN) and Component View (npm). For that reason, the view in use is something to ask the developer about directly during troubleshooting. The instruction to "ask explicitly" appears as step two of "Meeting SDK Triage Intake (What to Ask First)", a reference in the Zoom plugin for Claude in the anthropics/knowledge-work-plugins repository.